**I assumed `gateway.yaml.example` in the Claude Gateway Google Cloud example was a cloud-neutral template with no particular sign-in provider. Is that so?**

No, it is shaped for Google Cloud (GCP). The `gateway.yaml.example` file in `examples/gateway/gcp` of the anthropics/claude-code repository is a config template for Claude Gateway, and it makes two GCP-specific choices. Its upstream is Agent Platform, formerly known as Vertex AI, and its identity provider (IdP) is Google Workspace. Because Anthropic provides the files in this directory as a working example rather than a supported production deployment, you are meant to adapt the template to your own environment.